**Motion plugin in the Claude marketplace: eight tools, right? Which ones?**

Yes, the Motion plugin listed in the Claude marketplace on claude.com provides eight tools. Their names are:

- `get_chat`
- `get_chat_export`
- `get_motion_features`
- `get_session_status`
- `job_status`
- `list_chat_exports`
- `list_chat_messages`
- `list_chats`

Four of the names begin with `get_`, three begin with `list_`, and the remaining one is `job_status`. The plugin's listing describes its purpose as browsing existing Motion chats, reading their messages, checking existing job status, and retrieving saved video exports with fresh download links. The listing also says to create and edit videos only in the Motion app at https://motion.so.